**Q: I reused my parser for consent grants on consent revocations, since I assumed the two events have identical fields. Why does it crash on some of them?**

A: The two shapes differ. In the Claude Compliance API activity feed (`GET /v1/compliance/activities`), `user_consent_revoked` records that a user revoked a previously granted consent for a specific entity. On `user_consent_recorded`, the grant event, `consent_type`, `entity_id` and `entity_type` are required strings. On `user_consent_revoked`, those three fields are optional and nullable, so each can be missing or null. The revocation event also has a field that the grant lacks, `consent_id`, which is likewise optional and nullable. In Python, read them defensively:

```python
consent_id = activity.get("consent_id")
consent_type = activity.get("consent_type")
entity_id = activity.get("entity_id")
entity_type = activity.get("entity_type")
```